The `409` status in the Claude Tag API covers a narrow window: the time during which your request is running. With no error code attached, it means that something else changed or removed the resource in that window. A change that completes after your read but before your write produces no `409`. When the response does hold a value in `error.details.error_code`, look the code up in the API's list of error codes and follow its entry. The API is in beta, for Claude Enterprise organizations only.